**The "Agents and workflows" module**

"Agents and workflows" is the last teaching module of the Claude Academy course "Building with the Claude API." An introductory lesson of the same name leads into Parallelization workflows, Chaining workflows, Routing workflows, Agents and tools, Environment inspection, and Workflows vs agents. The Quiz on Agents and Workflows follows, and after it comes the course's Final Assessment.